To find out when a participant begins or ends a screen share, a Zoom Video SDK for Web app needs both the new state and the identity of the sharer. Both arrive in a single event payload, as `state` (with the value `'Active'` when sharing starts and `'Inactive'` when it stops) and `userId`. The event to listen for on the client is `active-share-change`.

```javascript
client.on('active-share-change', async (payload) => {
  const { state, userId } = payload;
  if (state === 'Active') {
    // Someone started sharing
  } else if (state === 'Inactive') {
    // Sharing stopped
  }
});
```